`name`, `description` and `input_schema` make up the definition of a custom tool that runs asynchronously on the Messages API, exactly as they do for any other custom tool. No async flag exists in the definition:

```json
{
  "name": "run_tests",
  "description": "Run the test suite of one package. A run takes minutes.",
  "input_schema": { "type": "object", "properties": { "package": { "type": "string" } }, "required": ["package"] }
}
```

Here `package` is a required string. The call becomes async later, when the application answers it with a `tool_result` whose `status` is `"running"`. The request also has to declare the wait tool, and the model has to be Claude Opus 4.8 or newer.